Status `409` without an `error_code`, returned by `POST /v1/organizations/plugins/{plugin_id}/versions` in the Claude Enterprise Plugins API, signals that the plugin is busy. Either a different upload to it or a change of its served version has not finished yet. The remedy is to retry shortly. Check the `error_code` first, since `409 skill_name_taken` on the same endpoint calls for a different fix.